The cohort summary template of `/semester-handoff`, a skill in the legal-clinic plugin of Anthropic's claude-for-legal repository, begins with four counts: departing students, incoming students, active cases transitioning, and cases closing at semester end with no transition. A Transitions table comes next:

```markdown
| Case | Outgoing | Incoming | Practice area | Urgency |
|---|---|---|---|---|
| [case_id] | [name] | [name or TBD] | [area] | [standard / deadline within 2 weeks / urgent] |
```

Each case is given one of three urgency ratings: standard, deadline within 2 weeks, or urgent.